`remove` exists in two places in the Python SDK's Claude Admin API, and the two differ in reach. `client.organization.users.remove` takes a `user_...` ID, removes the person from the organization and returns an object with `id`. `client.organization.workspaces.members.remove` takes the same ID plus `workspace_id`, removes the person from that one workspace and returns an object with `user_id`. In a Claude Console organization, either call sends an access token from `ANTHROPIC_AUTH_TOKEN`, with `ANTHROPIC_API_KEY` unset.

```python
client = anthropic.Anthropic()

removed_user = client.organization.users.remove("user_01WxYzAbCdEfGhJkMnPqRsTu")

print(f"id: {removed_user.id}")
```